An output style in Claude Code belongs to the main-conversation state that doesn't reach an ordinary subagent. A subagent runs its own system prompt, so the output style you chose doesn't shape its responses. The exception is a fork, the kind of subagent that doesn't start from a fresh, isolated context: a fork's responses are shaped by your output style.